The MCP Inspector belongs to the MCP development tools, the part of the Model Context Protocol (MCP) that supplies tools for developing MCP servers and MCP clients. Its repository is github.com/modelcontextprotocol/inspector. The development tools are one of four MCP projects, alongside the MCP Specification, the language-specific MCP SDKs and the MCP Reference Server Implementations.